Hockey teams and figure skaters share one ice rink, and its developer wants Claude to put their sessions on the calendar. The first attempt pastes a Python function signature into the chat message and hopes for usable arguments.

The Claude Messages API has a dedicated place for this: a `tools` list sent alongside the user message. Each entry gives the tool a `name`, a plain-language `description`, and an `input_schema`, a JSON Schema object describing the arguments Claude should pass. Claude weighs the user's request and the tool description to determine whether to call the tool, so the description should say what the function does.

```python
tools = [
    {
        "name": "create_calendar_event",
        "description": "Create a calendar event with attendees and optional recurrence.",
        "input_schema": {...},  # JSON Schema for the arguments
    }
]
```

The Python SDK takes the list as `tools=tools` in `client.messages.create`, for example with `model="claude-opus-5-6"`.